**I've run container fleets for years, so my instinct is to self-host the Claude Managed Agents sandbox from day one. Any reason not to?**

Being able to host it isn't the test. For Claude Managed Agents (beta), pick a self-hosted sandbox only if the agent's tools must run on infrastructure you control.

Otherwise, use a cloud environment. It's the default, and it's the recommended starting point for anyone who is new to Managed Agents or unsure which option fits. Anthropic runs an isolated container for each session with common languages and tools already installed, which leaves you nothing to host. The Managed Agents quickstart uses a cloud environment too, so starting there matches the setup it walks through.